Under Amazon Bedrock (`bedrock-runtime`), per-message effort is a beta covering Claude Fable 5.2, Claude Mythos 5.2, Claude Fable 5.1, Claude Opus 5.6, Claude Opus 5.5 and Claude Sonnet 5.6. The feature sets a new effort level for later turns of a conversation. Sonnet appears once, as Claude Sonnet 5.6, and Haiku does not appear. Requests must opt in through the body rather than a header, as in this JSON fragment:

```json
{
  "anthropic_beta": ["mid-conversation-output-config-2026-07-01"]
}
```